Every time a product manager at a travel app wanted a chart on feature usage, she filed a request and waited for a data analyst or an engineer. She wondered whether any large company had let product staff answer such questions themselves.

PayPal's product organization did, according to the PayPal case study on claude.com. Its product team built a custom MCP server for data queries and retrieval. The study reported that teams in PayPal's product organization could then self-serve their product analysis and dashboard creation through Claude. The result it described was reduced reliance on engineering and data analysts. The arrangement had two parts: the custom MCP server, which PayPal's own product team built, and Claude, through which product teams did the analysis and made dashboards.